To know its starting context and learn of later changes, a Zoom Contact Center app can read the initial context and status, then subscribe to the events that report changes in engagement context and status. Both actions come after the SDK has been configured with engagement capabilities. Together these form the opening three steps of the recommended pattern in the partner-built Zoom plugin's Contact Center lifecycle guide.